Before writing any real features, the volunteer who maintains a community library's website wants the smallest possible Python script that proves she can reach Claude and get words back. A book-recommendation tool comes later.

A single Messages API call does this. In the Python SDK, she creates a client with `anthropic.Anthropic()` and calls `messages.create` with three arguments:

```python
import anthropic

message = anthropic.Anthropic().messages.create(
    model="claude-opus-5-6",
    max_tokens=1024,
    messages=[{"role": "user", "content": "Hello, Claude"}],
)
print(message)
```

The `model` argument names the model, here `claude-opus-5-6`. The `max_tokens` argument is set to 1024. The `messages` argument is a list of turns, each with a `role` and `content`, and this test has one `user` turn whose content is a plain string. Once the printed message shows a reply, she can swap the greeting for a reader's description of a favorite novel.